Civic IQ uses the term "pre-RFP signals" for projects that government agencies discuss in public council and board meetings. Its Claude marketplace listing says these discussions often take place months before a solicitation is published. RFP stands for request for proposals, one kind of solicitation. Civic IQ, which serves companies selling to US state and local government, lets a user search these signals from inside Claude, and signal search is included in its free plan.